**There's no `claude_chat_deleted` for this chat in the Compliance API Activity Feed, so it must still exist. Correct?**

Not necessarily: the absence of a `*_deleted` activity doesn't show that content survives. When your organization's retention policy removes a chat, a project or a published artifact, the feed logs no `claude_chat_deleted`, `claude_project_deleted` or `claude_published_artifact_deleted` activity for it. An inventory built by subtracting deletion events would miss those removals.

What the feed does capture is a change to the policy itself. When an admin edits it, you'll see a `claude_organization_settings_updated` activity with a `data_retention_periods` update.